**When someone at Deepgram works out a good Claude workflow, how do other people get it?**

It gets shipped as a skill. At Deepgram, a solution that turns out to be reusable becomes a SKILL.md file in the shared deepgram/agents repository, where the whole company can use it and improve it. The idea, as Anthropic's case study frames it, is to solve a problem once and then distribute the solution.

This isn't limited to programming. Non-coding work at the speech-model company runs the same way, with Slack messages becoming Asana tickets or incident investigations.